**Code review: a proposal to ship a Claude Agent SDK demo**

*The proposal.* A teammate suggests taking the Simple Chat App from `anthropics/claude-agent-sdk-demos`, adding a logo, and launching it for customers. The plan also asks for an example of session persistence.

*Comment 1 (blocking): do not deploy the demo.* The applications in this repository are demos by Anthropic that illustrate ways of building with the Claude Agent SDK. They are intended for local development only. Production deployment and use at scale are both things they should not be put to, and a customer launch is a production deployment.

*Comment 2: the license does not change that.* The code is under the MIT license, but it is sample code for demonstration purposes and is provided as-is. The local-only warning still stands.

*Comment 3: keep it as a reference.* The Simple Chat App is worth running locally. Its React + Express chat UI is backed by the SDK, and it demonstrates the whole conversation loop over WebSocket, including streaming responses.

*Comment 4: for persistence, read Hello World V2.* That demo gives examples for the V2 Session API, whose names follow the pattern `unstable_v2_*`. In place of a single `query()` generator, it has separate `send()` and `stream()` calls, and the examples cover multi-turn conversation and session persistence patterns.

*Verdict.* Changes requested. Study both demos on a development machine and remove the step that deploys demo code.